**Create key dialog in claude.ai shows no compliance scopes**

*The dialog opens, but nothing like `read:compliance_activities` is selectable. A colleague can't even see the **API** page under Organization settings. Same problem?*

Both symptoms have the same two possible causes. The first is role: the signed-in account may not be allowed to create Compliance Access Keys, the Claude Enterprise credentials for the Compliance API. The organization's primary owner or an organization owner can create them. The second is that the Compliance API has not been enabled for the organization. For Claude Enterprise, the primary owner enables it on the API settings page in claude.ai. If the parent organization is enrolled in Centralized Management, a parent organization owner enables it on the API keys page of admin.claude.com instead.